**Raising one turn to xhigh effort in Claude Code**

Running a single turn at xhigh effort with one keyword was a change in Claude Code 2.1.311, released October 26, 2026. It applied in the interactive terminal, through Anthropic's API, on four models: Opus 5.5, Sonnet 5.5, Haiku 5.5 and Fable 5.1. If Claude is already working, the remainder of the current turn is raised. The keyword is `ultrathink`. Its rainbow was limited at the same time: it shows only where effort can be raised, and never for a quoted word or a piece of a file path.